Replacing an entire clause tells a counterparty "we threw out your drafting," whereas a small edit tells them "we have specific asks." The first approach is aggressive, forces a full re-read of the clause and throws away wording that was acceptable. The second is quicker to read, understand and accept. For these reasons Claude is instructed to keep contract redlines as small as possible and to treat them as negotiation artifacts rather than rewrites. The guidance comes from the saas-msa-review skill for SaaS agreements in Anthropic's claude-for-legal repository.